**Add, List and Remove: workspaces of a service account**

Add Workspace To Service Account, List Workspaces For Service Account and Remove Workspace From Service Account are Claude API endpoints that manage a service account's workspaces from the service account side. Their paths begin with the service account's ID. `POST` adds a workspace, `GET` on the same path lists the account's workspaces, and `DELETE` with a `workspace_id` removes one. Each needs an OAuth access token with the `org:admin` scope, and Admin API keys are not accepted.

```
POST   /v1/organizations/service_accounts/{service_account_id}/workspaces
GET    /v1/organizations/service_accounts/{service_account_id}/workspaces
DELETE /v1/organizations/service_accounts/{service_account_id}/workspaces/{workspace_id}
```